Console Admin API keys meet two rules about parent organizations when they call the beta Safety Cases API on Claude Platform. First, a key sees the Safety Cases of its own organization and no others, and being under a parent organization does not widen that. Second, a key created before its organization joined a parent organization loses access and receives a 403 response. Creating another Console Admin API key restores access.